# Code review: wiring MCP tools into a Spring AI ChatClient (Java)

The change under review builds a Claude chatbot on Spring AI's Model Context Protocol (MCP) client, following the `brave-chatbot` example for protocol version 2025-11-25.

```java
var chatClient = chatClientBuilder
    .defaultSystem("You are useful assistant, expert in AI and Java.")
    .defaultTools(SyncMcpToolCallbackProvider.builder().mcpClients(mcpSyncClients).build())
    .defaultAdvisors(MessageChatMemoryAdvisor.builder(MessageWindowChatMemory.builder().build()).build())
    .build();
```

**The builder chain is approved.** It sets a system prompt, passes the MCP clients to `SyncMcpToolCallbackProvider` as the default tools, and adds a memory advisor. `MessageWindowChatMemory` is the part that maintains the conversation memory.

**The `pom.xml` is missing a dependency.** It lists `spring-ai-starter-mcp-client` alone. The example needs `spring-ai-starter-model-anthropic` as well, under the same groupId, `org.springframework.ai`. Please add it.

**The tool callback property can stay as it is.** The author asked whether leaving out `spring.ai.mcp.client.toolcallback.enabled=true` stops the tools from being registered. It does not, because the property is enabled by default. It controls the tool callback mechanism, which automatically registers all MCP tools as Spring AI tools.

**Client customization has a supported hook.** The description mentions adjusting the MCP clients later. Spring AI accepts `McpClientCustomizer<McpClient.SyncSpec>` or `McpClientCustomizer<McpClient.AsyncSpec>` beans for that purpose.

**One question before production.** Is the target application WebFlux-based? If so, `spring-ai-starter-mcp-client-webflux` can take the place of `spring-ai-starter-mcp-client`. It behaves similarly, uses a WebFlux-based Streamable HTTP transport, and is recommended for production deployments.